Two customers of a small invoicing app wrote in on the same morning to say they had each received the same payment confirmation twice. The backend engineer on call also noticed that nobody had written down which event in the product triggers which message.

Both problems appear in the Claude marketplace listing for the Transactional Email & Deliverability - Automations.app plugin. The listing says the plugin maps webhooks and product events to email templates, and that it prevents duplicate sends. A webhook is an automatic notification that one system sends to another when something happens, and a template is the reusable layout and text of an email. The mapping addresses the engineer's missing record of which event leads to which email, while duplicate prevention addresses the repeated confirmations. The plugin has 8 skills and is meant for ecommerce, SaaS, and service websites.